**Q: I come from a UX research background. What methods does the research skill in Anthropic's Product Management plugin include?**

The skill is called `user-research-synthesis`, and it covers four methods: thematic analysis, affinity mapping, persona development, and opportunity sizing. It is one of seven skills in the Product Management plugin, which Anthropic publishes in its knowledge-work-plugins GitHub repository.

The plugin also has a slash command for research work, `/synthesize-research`, which synthesizes user research from interviews, surveys, and tickets. That command identifies themes, builds personas, and surfaces opportunity areas with supporting evidence.